**Upgrading the Zoom Video SDK in an iOS app. What should I recheck?**

The iOS versioning reference in the Zoom plugin's video-sdk skill (anthropics/knowledge-work-plugins repository) names two checks on the app side. On an upgrade, recheck the Swift/ObjC bridge, which connects Swift and Objective-C code, along with the framework embedding settings. When the move crosses a minor or major version, also audit deprecated APIs from the iOS reference. The conditions differ: the bridge and embedding recheck is advised on upgrade generally, whereas the deprecated API audit is tied to moving between minor or major versions. The same compatibility notes also advise keeping the iOS SDK and the backend token claims on the same release train.